**Q: Hi! Our connector in the Claude directory lets people upload and download files, and we're moving those to a new domain. Where do I tell Claude about it?**

Use the **File hosts** setting. Open your connector in the developer portal at claude.ai/directory/manage, switch to the **Settings** tab, and go to **File hosts**. There you can add or remove the hosts that your remote MCP server uses for file uploads and downloads, so you'd add the new domain and remove the old one when you no longer need it.

Hosts are subject to Anthropic's approval, so plan for an approval request when you schedule the move.